A debate-prep app builds evidence briefs for university teams. A small model gathers material, and the developer must decide which work stays with the large model and when duplicating that model is justified.

The Claude Managed Agents (beta) research pattern answers in the lead's configuration. The `claude-opus-5-6` lead is prompted to keep verification and the final synthesis, and to spawn a copy of itself only for a sub-analysis that needs its full capability. Its `description` says that a copy can own one large sub-analysis. These arguments go to `client.beta.agents.create` in the Python SDK:

```python
description="Plans and synthesizes research. A copy can be spawned to own one large sub-analysis.",
model="claude-opus-5-6",
system="... Keep verification and the final synthesis for yourself; spawn a copy of yourself only for a sub-analysis that needs your full capability.",
```

Copies come from a `{"type": "self"}` entry in `subagents.predefined_agents`. They run the same model, while bulk reading goes to a worker billed at its own model's rates.